Months ago, an event-ticketing team emptied out every revision of an old seating-chart instruction folder but kept the folder itself for later. Now that their code has left the preview release, the folder is missing from listings and fetching it fails.

This is expected in the Claude Skills API. The `skills-2025-10-02` beta allowed deleting a Skill's only version, which left a Skill with no versions. Such a Skill has no current version to return, so `GET /v1/skills/{skill_id}` answers with a 400 error and list responses omit it.

The team has two ways forward. Uploading a version to the Skill ends both symptoms, so it can be fetched and listed again. If seating charts no longer need it, the Skill can still be deleted with `DELETE /v1/skills/{skill_id}`.